A home renovation estimator stores every chat with a contractor in its own database. The developer wants Claude to stop rereading old supplier lookups, but dreads maintaining two transcripts, a full one for the app and a trimmed one for the model.

Server-side context editing, a beta on the Claude API, removes the need for that second copy. The API trims the context after the request arrives and before the prompt reaches Claude. The application goes on holding and sending the complete, unmodified conversation, and it never has to reconcile that record with the edited version.

In the Python SDK, add two arguments to `client.beta.messages.create(...)`:

```python
betas=["context-management-2025-06-27"],
context_management={"edits": [{"type": "clear_tool_uses_20250919"}]},
```

The `clear_tool_uses_20250919` strategy clears the oldest tool results once the prompt passes a threshold, 100,000 input tokens by default. The estimator's database still contains every lookup in full.